If Claude Code refuses a cloud session because the claude.ai login expired or was rejected, the fix is to sign in again, and since version 2.1.299 (October 14, 2026) the message names the command, `claude auth login`. Other causes were covered earlier, on October 9, 2026: from version 2.1.296 the refusal errors identify an overriding API key or auth token and give the reason an organization's policy failed to load.